A founder of a small tutoring business wants to put together a complete web app, with a front end for students and a backend that stores their bookings, and then get it running live. She has chosen Base44 as her platform and works with Claude, so she looks for something that gives Claude the relevant know-how.

The Base44 plugin, listed in the Claude plugin marketplace on claude.com, is made for this job. Its listing describes it as a way to "Build and deploy Base44 full-stack apps with CLI project management and JavaScript/TypeScript SDK development skills." The two halves match her two needs: the CLI skills deal with managing the project from the command line, and the SDK skills deal with writing JavaScript or TypeScript code that talks to Base44 services. She can find the plugin at claude.com/marketplace/plugins/base44.